**Runbook: the yearly conference proceedings job on the Claude API**

This runbook covers the processing of paper submissions and the bound proceedings volume, all delivered as PDFs.

*Step 1: Screen the files.* Document quality affects results. Confirm that each PDF uses standard fonts, that its text is clear and legible, and that landscape poster pages are rotated upright.

*Step 2: Divide what is too large.* Split big PDFs into chunks when needed. The bound volume is the usual candidate, and the paper boundaries make natural cut points. Dense PDFs can fill the context window before they reach the page limit.

*Step 3: Estimate the cost.* Per-page figures are only typical values. Run token counting on the actual PDFs to get estimates for these particular files.

*Step 4: Process the submissions.* Batch processing is the feature for documents at high volume, and the Message Batches API takes many PDFs in one request.

*Step 5: Fill the index.* The program database has a tool that records a title, authors and keywords. With tool use, Claude extracts that specific information from each paper and supplies it as tool inputs.

*Step 6: Serve the editors' follow-up questions.* Editors return to the same paper many times, so enable prompt caching, which improves performance on repeated queries. In the Python SDK, the cached block for a Messages API request is the following, where `pdf_data` is the base64-encoded PDF as a string:

```python
{
    "type": "document",
    "source": {
        "type": "base64",
        "media_type": "application/pdf",
        "data": pdf_data,
    },
    "cache_control": {"type": "ephemeral"},
}
```

Before deploying, check that `cache_control` is a sibling of `source` and has not been nested inside it.